**Is it true that moving to wind power left AES with far more equipment to look after than a traditional plant would need?**

Yes, according to Dr. Sean Otto, Senior Director of Data Science and Analytics at AES. In Anthropic's case study on AES's use of Claude, he described the shift to renewables as a multiplication of assets: "With traditional power plants, you might have one large turbine generating a gigawatt of power. But with wind energy, each turbine only generates 1.5 megawatts, so you need 75 to match that output. Instead of maintaining one piece of equipment, we're now managing 75 separate assets." The case study says this growth in assets required AES to rethink its safety and maintenance processes completely.